Attendees of a book club's online meetings stare at an empty question box and type nothing. The volunteer who maintains the club's Windows app, Dmitri, would like to offer them a few ready-made prompts.

The Zoom Meeting SDK for Windows supplies suggested questions for AI Query, its AI Companion feature for asking about meeting content. Once the feature is active, `onQueryStateStarted` passes in an `IMeetingSendQueryHandler`, whose `GetDefaultQueryQuestions()` returns an `IList<const zchar_t*>*`. The AI Companion example in the partner-built Zoom plugin checks that pointer for null, then walks the list with `GetCount()` and `GetItem(i)` and shows each entry in the UI.

```cpp
void onQueryStateStarted(IMeetingSendQueryHandler* pHandler) override {
    if (pHandler) {
        IList<const zchar_t*>* defaultQuestions =
            pHandler->GetDefaultQueryQuestions();
        if (defaultQuestions) {
            for (int i = 0; i < defaultQuestions->GetCount(); i++) {
                const zchar_t* question = defaultQuestions->GetItem(i);
                // Display in UI
            }
        }
    }
}
```